A `jti` value that repeats across requests is expected with agent identity tokens in self-hosted Claude Managed Agents. The server signs a new token, a short-lived JWT naming the agent, for each tool listing or tool call, yet a single listing or call can span several requests that all carry that token. The receiving MCP server or gateway should accept the repeated `jti`.